Two multipliers, 1.25x and 2x of the input price, separate the cache lifetimes that a Claude API developer can choose from. Paying 1.25x to write a prefix buys the default 5-minute prompt cache, while paying 2x buys the 1-hour cache duration. Both multipliers matter on every miss as well as on the first write. A request whose prefix is no longer cached gets no read discount on any part of it, and the whole prefix is billed again as a cache write, whichever of the two durations was selected.